A solutions architect at a publishing house is designing an editorial pipeline on the Claude API. Some steps could run side by side, some must follow one another, and some manuscripts need sending down different paths by genre. She is also unsure whether to fix the steps herself or let Claude work more freely with tools. "Agents and workflows", a module of the Claude Academy course "Building with the Claude API", covers these choices. Parallelization workflows, Chaining workflows and Routing workflows correspond to her three patterns. Agents and tools and Environment inspection treat the agent side, and Workflows vs agents compares the two approaches she is weighing. She can begin with the opening lesson, also called Agents and workflows, and finish with its quiz, after which the course's Final Assessment follows.